A database administrator at a travel booking firm had lost every replica but one overnight. All requests were succeeding, and her colleague suggested waiting until morning.

The `incident-investigate` checklists in Anthropic's claude-tag-oncall plugin include a severity question that fits: is there a workaround, and is margin left? Urgency goes down when users can retry, when they can take another path, or when a temporary mitigation is holding. It goes up when the system is running on its last replica, zone or provider, even while nothing is failing yet. By that reasoning, her single remaining replica raises urgency despite clean traffic, since no margin is left. Claude applies this when the team's oncall memory, its shared oncall notes, is silent on severity or a level needs arguing; the team's own recorded levels take precedence.